**Q: New to Claude Managed Agents here. If my agent needs help from other agents, what are my options?**

With multiagent orchestration (beta), the agent that your session runs has two ways to hand work off:

- **Subagents:** the agent delegates tasks itself, then reads the report that each subagent returns.
- **Dynamic workflows:** the agent writes a workflow, which is a program that runs many agents in the background and combines their results.

A third option brings in help without handing anything off. The agent can consult an **advisor** model for guidance while it continues to do the work itself. So subagents and workflows move the work to other agents, while an advisor contributes only guidance.